# The life of a deferred server tool call

One Claude API request may declare tools of both kinds in a single list. An entry like `{"type": "web_fetch_20250910", "name": "web_fetch", "max_uses": 5}` enables a server tool, which the API executes. Beside it can sit a user-defined client tool such as `run_command`, whose `input_schema` is an object requiring a string named `command`. A fetch that Claude requests directly can then pass through four stages.

**Requested.** A `server_tool_use` block appears with an `id` beginning `srvtoolu_`.

**Waiting.** The response ends before the fetch runs, in one of two ways:

| `stop_reason` | Client `tool_use` waiting? | Next request |
|---|---|---|
| `pause_turn` | Never | Assistant content re-sent as-is |
| `tool_use` | Yes | Response sent back, plus a user message of client `tool_result` blocks |

Requests that enable Resumable Messages (beta) continue a `pause_turn` with the resumption token.

**Executed.** Whichever row applied, the API runs the pending tool as the next request begins.

**Reported.** After a mixed turn, the new response opens with the result:

```json
{
  "type": "web_fetch_tool_result",
  "tool_use_id": "srvtoolu_01HxbWnMRmbWyMfUtJKC45rA",
  "content": {
    "type": "web_fetch_result",
    "url": "https://example.com/article",
    "content": {
      "type": "document",
      "source": {
        "type": "text",
        "media_type": "text/plain",
        "data": "Full text content of the article..."
      }
    }
  }
}
```

New text comes next, with a new `stop_reason` such as `end_turn`. The original call is not shown again in this response, so the link back to it is `tool_use_id` matching the earlier block's `id`, not placement.